# Post-incident review (illustrative): a longer SPIRE token lifetime blocked Claude API access

**Background.** A reporting job authenticates to the Claude API with Workload Identity Federation. SPIRE issues it a JWT-SVID, a signed JWT carrying its SPIFFE ID, and the job presents that token to Anthropic's token-exchange endpoint.

**What happened.** A startup script fetched one JWT-SVID and saved it. SPIRE's built-in lifetime for these tokens is 5 minutes, so the saved token soon expired. To compensate, an engineer overrode the lifetime on the job's registration entry, setting it to two hours. Every exchange was then rejected.

**Cause.** Each federation issuer registered with Anthropic has a maximum token lifetime, 1 hour by default, and this issuer used the default. The endpoint refuses any identity token that lives longer than the maximum, no matter which SPIFFE implementation issued it. The server-wide setting, `default_jwt_svid_ttl = "5m"`, was within the limit. The entry-level override was not, and both must stay at or below the maximum.

**Fix.** The override was removed and the one-time fetch was replaced by spiffe-helper. This utility connects to the SPIRE Agent socket, requests a JWT-SVID for a given audience, saves it to a file and fetches a replacement before expiry, which supplies the continuous rotation that a 5-minute token requires.

```text
agent_address = "/run/spire/sockets/agent.sock"
cert_dir      = "/var/run/secrets/anthropic.com"
daemon_mode   = true

jwt_svids = [{
    jwt_audience       = "https://api.anthropic.com"
    jwt_svid_file_name = "token"
}]
```

In this `helper.conf`, `agent_address` locates the Agent socket, and `jwt_audience` holds the audience that the Claude API requires. The `daemon_mode = true` line only makes the behavior visible to readers, since the helper runs as a daemon by default.